Andile Vu is writing an internal cleanup tool that removes skills through the Claude API. His first draft checks each ID against a regular expression that expects a fixed number of characters, and it stores IDs in a fixed-width database column.

That check is risky. The Delete Skill endpoint in the Claude API's beta reference, `DELETE /v1/skills/{skill_id}`, takes exactly one path parameter, `skill_id`. It is a string that uniquely identifies the skill, and Anthropic states that the format and length of these IDs may change over time. An ID such as `skill_01JAbcdefghijklmnopqrstuvw` shows what one looks like in an example, but the shape is not guaranteed.

Andile drops the pattern check, stores the ID as a variable-length string, and places it unchanged into the path when he sends the `DELETE` request.